**Pull request description: run compaction in the background (Python SDK)**

*Summary.* The recipe assistant on `claude-opus-5-6` no longer blocks while Claude summarizes the conversation. This change adopts background compaction (beta `compact-2026-09-04`) on the Claude API.

*What stays the same.* The compaction request's arguments and the compaction block that comes back match the blocking loop we had before. Our handling for continuing from the summary, for a missing summary and for errors still applies. The concurrency is ours, supplied by Python's `concurrent.futures`.

*What changes.*

1. The call is submitted to `executor = ThreadPoolExecutor(max_workers=1)` and tracked as `pending: Future[BetaMessage] | None`.

```python
sent = len(history)
pending = executor.submit(
    client.beta.messages.create,
    model="claude-opus-5-6",
    max_tokens=16000,
    system=SYSTEM,
    betas=["compact-2026-09-04"],
    messages=history.copy(),
    compaction={"type": "summarize"},
)
```

2. A new helper writes the block to the front of the history as the content of an `assistant` message, replacing only the first `sent` entries.

```python
def swap_in(history, summary, sent):
    if summary.stop_reason == "compaction":
        history[:sent] = [{"role": "assistant", "content": summary.content}]
```

3. Each turn starts by checking `pending.done()`. When it is true, the loop calls `swap_in` with `pending.result()` and sets `pending = None`.

4. After the loop, the program collects a request that is still running.

```python
if pending is not None:
    swap_in(history, pending.result(), sent)
executor.shutdown()
```

*Note for reviewers.* Step 4 is the one place where we deliberately wait. Without it, a conversation that ends during a compaction would be saved or continued without the summary that was already on its way.